Timing decides how an agent's configuration can be adjusted for a session in the Claude Managed Agents beta. After creation, the adjustable agent-configuration fields shrink to two, the tools and the MCP servers, both updated through `sessions.update()` on an `idle` session. A different model, a different system prompt or different skills have to be chosen earlier, in the request that creates the session. That request's `agent` field takes the `agent_with_overrides` form, which accepts `model`, `system` and `skills` for that session only.